**Q: What does a model entry look like in the Claude apps gateway config? Can I paste in all the provider lines in case we add those providers later?**

Leave out the providers that you don't use. Every key under `upstream_model` has to match the `name` of a configured upstream, which defaults to the provider name, and a key with no matching upstream makes the gateway fail at boot.

An entry in the `models` block of `gateway.yaml` has an `id` and an `upstream_model` map. It can also carry a `label` and an optional `description`, which appears in clients that surface it:

```yaml
models:
  - id: claude-opus-4-8
    label: Claude Opus 4.8
    upstream_model:
      anthropic: claude-opus-4-8
      bedrock: us.anthropic.claude-opus-4-8
      foundry: your-opus-deployment-name
```

The `bedrock` value can be an inference-profile ARN instead. This entry boots only when upstreams named `anthropic`, `bedrock` and `foundry` all exist.